Accuracy rose from 45.3% to 61.6% once the model could filter its own tool outputs, Anthropic reported in April 2026. The company used the gain, in its article on agent harness design, to show that letting Claude orchestrate tool calls through code also helps on non-coding evaluations. The model tested was Opus 4.6, and the benchmark was BrowseComp, which measures how well agents can browse the web.